**Our RAG system pastes retrieved passages into the prompt and asks Claude to quote its sources. Is there something built in for this?**

There is. The Claude API has a search results feature: results from your RAG (retrieval-augmented generation) pipeline can be passed as first-class content blocks, and citation support is built into them. Citations return the exact passages that support each claim, so you can check an answer and show users where it came from. Compared with prompting for direct quotes, the citations feature might also lower your costs, since the quoted passage in a citation's `cited_text` field does not count toward output tokens.